After a teammate committed an automatic dependency install to the repository, Sofia noticed it also ran on her laptop, where she prefers to manage packages herself. The team only wanted it in Claude Code cloud sessions.

The install comes from a SessionStart hook, which runs after Claude Code launches in local and cloud sessions alike. The script can tell where it is by reading the `CLAUDE_CODE_REMOTE` environment variable. A cloud session's VM carries that variable as `true`, and it is never `true` locally. Placing the check at the top of the hook's script scopes everything below it to the cloud:

```bash
#!/bin/bash

if [ "$CLAUDE_CODE_REMOTE" != "true" ]; then
  exit 0
fi

cd "$CLAUDE_PROJECT_DIR" || exit 1
pip install -r requirements.txt
exit 0
```

On Sofia's laptop the script exits before installing anything.